Zero data retention (ZDR) eligibility extends to prompt caching on Claude Platform, although restrictions apply to Covered Models. Prompts and Claude's outputs are not stored. What is held in memory consists of KV cache representations and cryptographic hashes, which remain for the cache TTL (the entry's lifetime, 5 minutes by default or 1 hour) and are promptly deleted after it expires.